**Questions and answers: getting a workspace's Claude spans into one trace**

*My workspace's spans never reach our observability platform. What should I check?*
Look at coverage. A destination, the configured OTLP endpoint for Claude API spans, gets data when it is enabled and covers the workspace where the request or session runs. **All** includes every workspace, the Default Workspace and future ones among them. **Selected** includes only those chosen, and **All except** works like **All** minus those chosen.

*Can I add my workspace without being an organization admin?*
You can for a **Selected** destination, provided you hold the organization's developer role and the Workspace Admin role in that workspace. Point the **Workspace** filter at it and use the **More actions** menu on the destination's row. Claude Platform on AWS lacks the Workspace Admin role in the Console, so the IAM policy governs this there.

*How does an admin edit the coverage?*
On the OpenTelemetry settings page, the admin leaves the **Workspace** filter on **All**, clicks the destination, changes **Workspaces** and clicks **Save**.

*Spans arrive, but separately from my application's. How do I join them?*
With the Anthropic SDK, set up SDK tracing and call from within your span. In Python, place `client.beta.sessions.events.send(session.id, events=[...])` inside `with tracer.start_as_current_span("summarize_issues"):`. Your span wraps the SDK span, which wraps the API span. Send them all to one platform.

*What if I use another HTTP client?*
Copy the current trace context into the headers yourself. In Python, import `TraceContextTextMapPropagator` from `opentelemetry.trace.propagation.tracecontext` and run `TraceContextTextMapPropagator().inject(headers)` before sending. A POST to `https://api.anthropic.com/v1/sessions/{SESSION_ID}/events` also carries `x-api-key`, `anthropic-version: 2026-10-21`, `anthropic-beta: managed-agents-2026-04-01` and `content-type: application/json`.